**I've never written a rubric before. What should one look like for a Claude Managed Agents outcome? Does it need some special schema?**

A text rubric can simply be a Markdown list of checkable criteria held in a string. The harness grades each iteration of the agent's work against it. Here is a Python starter for a competitor-pricing report, meant to be tuned to your job:

```python
STARTER_RUBRIC = """# Report rubric - starter, tune the criteria
- Output is a single `report.md` in /mnt/session/outputs/
- Every claim cites a source URL
- Includes a summary table with one row per competitor
- Prices are current as of the run date and each row says where it was read from
- No placeholder text, TODOs, or empty sections remain
"""
```

Pass it in the `user.define_outcome` event as `"rubric": {"type": "text", "content": STARTER_RUBRIC}`.